At a college radio station, an agent built on the Claude API has tools that add tracks to the overnight playlist and delete scheduled slots. A student developer plans to fire one typical request twice to see whether its long instructions are reused, and the only playlist system configured is the one on air.

The test being planned is a prompt-caching cache probe: a scratch script that sends a representative request twice, byte-identical, prints the usage meters for both, and exits non-zero when the second `cache_read_input_tokens` is zero. Such a probe may execute the project's tools. Here that could mean real tracks added or real slots deleted.

Because these tools mutate state, the probe belongs in a scratch environment, such as a throwaway copy of the playlist system. The run also spends real tokens, so the student should get it approved before starting.